Chloe uses Claude Code inside a development platform that her employer licenses. She added `CLAUDE_CODE_USE_BEDROCK` to her settings file to switch providers, and nothing changed.

The likely reason is `CLAUDE_CODE_PROVIDER_MANAGED_BY_HOST`. Host platforms that embed Claude Code and manage model provider routing on its behalf set this environment variable. While it is set, Claude Code ignores three kinds of variables in settings files: provider-selection, endpoint, and authentication variables. Examples are `CLAUDE_CODE_USE_BEDROCK`, `ANTHROPIC_BASE_URL`, and `ANTHROPIC_API_KEY`.

The purpose is that user settings can't override the host's routing. Chloe's entry may be written correctly, but Claude Code disregards it in this environment, and a different base URL or API key in the same file would be disregarded too. The choice of provider rests with the platform that hosts Claude Code.